**Worked example: planning a Zoom Meeting SDK signature**

A developer is building an app on the Zoom Meeting SDK and consults the authentication reference in the Zoom plugin, the partner-built Claude plugin at `partner-built/zoom-plugin` in Anthropic's knowledge-work-plugins repository. Three questions come up in turn.

*Which method applies?* The reference assigns SDK JWT, a JSON Web Token signature, to Meeting SDK and Video SDK authentication. Its other two methods have different uses: OAuth 2.0 covers access that a user authorizes, and Server-to-Server OAuth covers server-side automation without user interaction. The developer picks SDK JWT.

*Where is the signature generated?* A first draft creates it in the client code, which would put a secret there. The reference recommends server-side generation and says never to expose secrets in client code, so the developer moves this step to the server.

*What times go in the signature?* Suppose the server generates it at 14:00:00. The reference recommends setting the expiry, `exp`, about 10 seconds after generation, which gives roughly 14:00:10. For the issued-at time, `iat`, the recommendation has a condition: if `exp - iat >= 2 hours` is required, set `iat` 2 hours in the past. In that case `iat` becomes 12:00:00.

| Field | Value in this example |
|---|---|
| Generation time | 14:00:00 |
| `exp` | about 14:00:10 |
| `iat` (when the 2-hour gap is required) | 12:00:00 |

The difference `exp - iat` is then about 2 hours and 10 seconds, so the requirement is met.